**Q: Lost my admin rights after enabling group mappings. Can a coworker give them back?**

Yes, provided that coworker is an Admin or Owner of the same organization. Losing access this way happens when the person enabling group mappings isn't in an Identity Provider group mapped to an Admin or Owner role, which drops them to User. Contact another Admin or Owner and ask them to change your role back. In Claude, they do it from Organization settings > Organization. In Claude Console, the place is Settings > Members. There they set your role to Admin or Owner again.